**Q: Do I have to type `/seo-audit` exactly to start the SEO audit in the Marketing plugin? I assumed only the slash command works.**

No, the slash command is just one trigger. The `seo-audit` skill in the Marketing plugin (anthropics/knowledge-work-plugins) is triggered when you run `/seo-audit`, and also when you ask for an SEO audit, keyword research, content gap analysis, a technical SEO check or a competitor SEO comparison.

If you do use the command, its argument hint shows the expected shape:

```
/seo-audit <url or topic> [audit type]
```

The first argument is the site to audit, or a topic in keyword research mode. The second is the kind of audit you want, and it defaults to a full site audit when you leave it out.